**Q: I get an approval screen every single time I use Sign in with Claude on the same app. Is something broken? And what am I handing over?**

Nothing is broken. With Sign in with Claude (in beta), you approve on each sign-in, and the page shows the app's requests before any data is shared. It can list up to four items:

- **Confirm your identity:** an ID issued only to that app, along with when and how you last logged in to Claude.
- **Share your email address:** the address and whether it's verified.
- **Share your name:** the full name on your Claude account.
- **Let (app) keep this access without you signing in again:** the app can look up your current name and email later, until you unlink it or the access expires.